**My Zoom Team Chat integration returns `Invalid access token`. That just means the token expired, right?**

Not necessarily. Expiry is only one of three common causes given in the error-codes reference of the team-chat skill in the Zoom plugin, a partner-built Claude plugin in the anthropics/knowledge-work-plugins repository.

The first cause listed is the wrong token type: a bot token used for a user API, or a user token used for a bot API. The second is missing scopes, meaning the token lacks permissions the call needs. The third is a token that has expired or been revoked. Before assuming expiry, check that the kind of token matches the API you are calling and that it carries the required scopes.